A florist has a wedding delivery leaving soon and tells Claude she cannot get through a full setup interview for Anthropic's Small Business plugin today.

The onboarding checklist in the plugin's `smb-onboard` skill covers this case. When the owner is short on time, the seven-question interview is compressed to questions 1, 3 and 4: industry and business type, top three headaches, and tools already in use. Those three are kept because they feed the most downstream skills in the plugin.

The florist therefore gives a one-liner about her business, names her three biggest headaches, and lists her daily tools. Team size, check-in cadence, brand look and output format are skipped. Skipped questions keep their defaults, so for output she gets visual pages.